"Send me the exact list of what to approve," the Entra administrator writes to a department's Claude owner. The owner plans to accept the standard choices for letting Claude look through mail, meetings, files and chats, but hasn't seen their names.

For the Microsoft 365 connector for Claude Desktop in Claude for Government, eight Default permissions come pre-selected under **Access** on the Config page's **Microsoft 365** card:

```text
Mail.Read
Mail.Read.Shared
Calendars.Read
Calendars.Read.Shared
Files.Read.All
Sites.Read.All
Chat.Read
OnlineMeetings.Read
```

If the owner keeps them all, the administrator adds each one to the Entra app under **API permissions** as a Microsoft Graph delegated permission, which reaches only what the signed-in member can already see. The message should also list `User.Read` and `offline_access`, since the connector always requests those two at sign-in.